**Anatomy of the deal flow slide in the S&P Global funding-digest skill**

The funding-digest skill belongs to the partner-built S&P Global plugin in the anthropics/financial-services GitHub repository. It has Claude produce a single PowerPoint slide that summarizes recent funding rounds from S&P Global Capital IQ data. The slide is built with the pptxgenjs library in the `LAYOUT_16x9` layout, with a width constant of 13.33 inches, and its parts are added in a fixed order: a dark header bar, four stat cards (Total Raised, # Rounds, Avg Pre-Money, Largest Round), key takeaways with logos, a centered top deals table with Capital IQ links, and a footer. The file is written to `/home/claude/deal-flow-digest.pptx`.

Color is tightly rationed. Company logos are the only full-color elements. Deal links appear in muted blue (`2B5797`), the one non-monochrome text color apart from the semantic red and green that mark negative and standout signals. Backgrounds, accent bars, decorative shapes and section dividers never receive color, and the tie-breaking rule is "When in doubt, leave it gray."

Logos come from the `simple-icons` npm package, which the skill says covers about 43% of typical deal flow companies. The remaining companies get an initial-based icon generated with `sharp`, and the icon style is kept consistent. Should either package fail to install, the skill falls back to initials drawn as pptxgenjs shapes, a gray ellipse with white text, which need no external dependencies.

The table also has limits. With more than 6 notable deals, only the top 6 by deal size appear, followed by the footnote "+N additional deals not shown." A row whose `transaction_id` does not produce a valid Capital IQ URL has its link cell omitted so that no broken link is included.